An admin of a Claude Enterprise plan had set Claude Fable 5.1 as a default and wanted to keep it that way while her team finished a project. She needs to know how Claude Fable 5.2 rolls out on Enterprise plans. At first it stays off until an admin enables it. Seven days after launch, two changes happen automatically: every role with any Fable model enabled gains Fable 5.2, and every default that points to a Fable model, such as Fable 5.1 or Fable 5, moves to Fable 5.2.

To prevent those changes, an admin has to opt out before they take effect. An admin who wants Fable 5.2 sooner can enable it without waiting the seven days.